**Channel member permissions in Claude Tag**

Channel members, meaning anyone who belongs to a Slack channel where Claude Tag has been added, can write the channel's memory and can create, list, or disable its scheduled jobs. They can also remove Claude from the channel with `/remove`, unless the Slack admin restricts it. Scheduled jobs run with the channel's credentials, so the member who creates one can't reach anything the channel itself can't.